An IT administrator at a logistics firm keeps a spreadsheet of everyone she has invited to the company's Claude organization, and she updates it by hand whenever someone joins or declines. The Claude Compliance API already records these events. Its activity feed, read with `GET /v1/compliance/activities`, follows an organization user invite through five activity types: `org_user_invite_sent`, `org_user_invite_re_sent`, `org_user_invite_accepted`, `org_user_invite_rejected` and `org_user_invite_deleted`. She can request only those with the `activity_types[]` query parameter, which cannot be combined with `exclude_activity_types[]`:

```
GET /v1/compliance/activities?activity_types[]=org_user_invite_sent&activity_types[]=org_user_invite_re_sent&activity_types[]=org_user_invite_accepted&activity_types[]=org_user_invite_rejected&activity_types[]=org_user_invite_deleted
```

The results are paginated. A page may hold fewer than `limit` activities while `has_more` is still `true`, so her script should continue paging until `has_more` turns `false`.